**Q: I'm new to this plugin and my firm hasn't connected any portfolio platform yet. What happens if I ask for a portfolio review anyway?**

The portfolio-rebalance-review skill in Anthropic's Claude for Financial Advisors plugin follows its Connector Placeholder Convention. Claude is told to say, "This is where I'd make a call out to [system] to pull [holdings/performance], but it isn't connected in this session," and then offer a fallback.

First comes an offer to search your firm's document store for an existing export or statement. If nothing turns up, Claude asks for a CSV/PDF export, a custodian statement or pasted holdings. It continues with whatever you provide and marks anything still missing "— pending [connector]" instead of leaving it blank, so a gap degrades only the part of the review that depends on it.